**The 20-block lookback and automatic caching**

The 20-block lookback window matters to Claude API prompt caching when one turn adds a lot of content. If a single turn appends more than 20 positions, the lookback can miss the previous cache entry. Automatic caching (the top-level `cache_control` field) is the wrong tool in that case, and explicit `cache_control` markers on content blocks should be used. When counting positions, a run of consecutive `tool_use` blocks collapses to one position, and a run of `tool_result` blocks also collapses to one.